**Q: First time writing a protocol here. What do I put under the "Study Population" heading in the template that comes with the clinical-trial-protocol skill?**

Directly under that heading, nothing. Section 5 (Study Population) of the NIH/FDA protocol template in the clinical-trial-protocol skill, from Anthropic's anthropics/healthcare repository, says: "No text is to be entered in this section; rather it should be included under the relevant subheadings below." Your content goes in the subsections, such as 5.1 Inclusion Criteria and 5.2 Exclusion Criteria, and together the subsections should describe the study population and participant recruitment. The template adds that the population you describe should be appropriate for the clinical trial phase and for the development stage of the study intervention, meaning the drug, biologic or device being studied.